Accurate summaries, dates, clear sources and verified links are the listed ingredients of one kind of Telegram post in the Claude marketplace plugin Telegram Posts Skills - Automations.app. That post may take the form of a weekly roundup, a news post, a bundle of resources or a digest for a channel. Of the plugin's 12 Agent Skills, the one that creates it is `telegram-editorial-link-digest`.